**Sending base64-encoded credentials from Claude to an MCP server**

A remote MCP server that expects the `Basic` scheme needs an `Authorization` value made of the word `Basic`, a space, and the base64-encoded credentials. In Claude's **Add custom connector** dialog you type that whole string yourself as the request header value. Some forms of the dialog present a **Send as** choice for the header; in those, the option to pick for this scheme is **Authorization (no prefix)**.